An IT administrator at a logistics firm runs the Claude apps gateway for staff who use Claude Desktop. She has two items on her list. She wants her policy to carry some of the newer Desktop settings, and she wants the telemetry from these users to arrive with the same fixed labels attached each time.

Claude Code 2.1.281 covered both. It added gateway support for newer Claude Desktop keys inside `desktop` policy blocks, among them `blockReadsOutsideWorkingDirectories` and `disableBypassPermissionsMode`, so she can place those keys in her `desktop` block. The release also added `telemetry.resource_attributes` to the gateway config. Labels set there are fixed, and they are put on the telemetry of Claude Desktop sessions and of `/login` sessions.